After a bookkeeping agent changed course halfway through a job, a team lead wants to see everything that reached it from outside, without the agent's own output. The agent runs in a Managed Agents session on Amazon Bedrock.

The beta List Events endpoint labels each event with a `type`, and eight types form the user and system group: `user.message`, `user.interrupt`, `user.tool_confirmation`, `user.custom_tool_result`, `user.define_outcome`, `user.tool_result`, `user.mcp_elicitation_response` and `system.message`. She names the ones she needs in the `types[]` filter:

```http
GET /anthropic/v1/sessions/{session_id}/events?types[]=user.message&types[]=user.interrupt&types[]=system.message
```

Two types carry caveats. Naming `user.mcp_elicitation_response` fails with a 400 error if the service does not support MCP elicitation. Amazon Bedrock also does not support outcomes, so a request that sends `user.define_outcome` fails with a 400 error.